**We've logged authentication results 4, 5 and 7 from our Zoom Windows client on different machines. My guess is that two are network trouble and one is something else. Is that correct?**

That matches the `AuthResult` table in the Zoom plugin, which is partner-built and lives in Anthropic's knowledge-work-plugins repository. `AuthResult` is the code that the Zoom Windows SDK returns after an authentication attempt. Code 4, `AUTHRET_OVERTIME`, is a request timeout, and the plugin advises checking the network. Code 5, `AUTHRET_NETWORKISSUE`, is a network problem, and the advice is to check the firewall or internet connection. Code 7 is the different one: `AUTHRET_CLIENT_INCOMPATIBLE` signals an SDK version mismatch, and the solution given is to update the SDK.